`agent_toolset_20260401` is the toolset that the agent in the claude-quickstarts Docker self-hosted sandbox demo is required to declare. It appears in the frontmatter of `agents/sandbox-demo.md`:

```yaml
tools:
  - type: agent_toolset_20260401
```

It has to be this toolset because it is the one served from inside the session's container by `ant beta:worker run`, the container's entrypoint. A server-default toolset includes tools that the worker does not own, and the session stalls waiting on them.